Code that assembles a JSON schema at runtime in Go can hand it to Claude's structured outputs, which make the response follow that schema, as a `map[string]any`. Reading from the outside in, the Claude Go SDK request is `anthropic.MessageNewParams`, its `OutputConfig` is an `anthropic.OutputConfigParam`, and the `Format` there is an `anthropic.JSONOutputFormatParam` whose `Schema` holds the map.

```go
outputConfig := anthropic.OutputConfigParam{
	Format: anthropic.JSONOutputFormatParam{
		Schema: schema, // map[string]any
	},
}
```

When the SDK should transform the map, use the beta API and pass it through `BetaJSONSchemaOutputFormat()`.